**Q: Primary Owner here, Claude Enterprise. Where's the button to export our org's data?**

It's in the organization settings, reachable from the Claude web app or Claude Desktop. The steps are the same for Team and Enterprise Primary Owners:

1. Click your initials in the lower left corner of your account.
2. Choose "Organization settings" from the menu.
3. Open "Data and privacy."
4. Click "Export Data."

The direct address for that settings page is https://claude.ai/admin-settings/data-privacy-controls. After the export is processed, a download link arrives by email. The option is limited to Primary Owners, so other roles in the organization can't run this export.